**When package ownership verification is skipped**

Some servers in the MCP Registry never go through package ownership verification, because their listing contains no package to verify. This happens when a Model Context Protocol (MCP) server is described purely by remote URLs. In the preview MCP Registry, a `server.json` that contains `remotes` alone can leave out the `packages` entry, and the package check has no effect on it.